**Quarterly checklist for an inventory of Claude models in production**

A team that calls several Claude models can run this review each quarter. The examples use Claude Fable 5.1, which is still available but is a legacy model, with Claude Fable 5.2 as the current Fable model.

1. **Collect every model string in the codebase.** The same model can appear under different strings. Claude Fable 5.1 is `claude-fable-5-1` on the Claude API, `anthropic.claude-fable-5-1` on Amazon Bedrock, and `global.anthropic.claude-fable-5-1` on Amazon Bedrock (bedrock-runtime). If a reviewer is unsure how model IDs, aliases and pinned snapshots work, the explanation is on "Model IDs and versioning": https://platform.claude.com/docs/en/about-claude/models/model-ids-and-versions.

2. **Record where each model is in its lifecycle.** Open "Model deprecations" at https://platform.claude.com/docs/en/about-claude/model-deprecations for the lifecycle status and the retirement commitment. Every Claude model is covered there, Claude Fable 5.1 among them, so the whole inventory can be checked in one visit. Claude Fable 5.1 has the status Active (legacy), with retirement not sooner than September 1, 2027.

3. **Refresh the rates in the cost sheet.** The full price list is at https://platform.claude.com/docs/en/about-claude/pricing, and it includes batch discounts and prompt caching rates. Fill in the cache read price separately for each row, since it differs by model. On Claude Fable 5.1, a cache read costs $0.25 per million tokens, which is 2.5% of its $10 base input price.

4. **Flag legacy rows for discussion.** For Claude Fable 5.1, the migration to consider is to Claude Fable 5.2.